**Q: I want a concrete SKILL.md that stops Claude Code from calling a UI change finished too early. What might one contain?**

The Claude Code team's June 2026 loops article offers an example skill, `verify-frontend-change`:

```
--- 
name: verify-frontend-change 
description: Verify any UI change end-to-end before declaring it done. 
--- 

# Verifying frontend changes 
Never report a UI change as complete based on a successful edit alone. Verify it the way a human reviewer would: 

1. Start the dev server and open the edited page in the browser. 

2. Interact with the change directly. For a new control (button, input, toggle): click it, confirm the expected state change, and screenshot before/after. 

3. Check the browser console: zero new errors or warnings. 

4. Use the Chrome Devtools MCP, run a performance trace and audit Core Web Vitals.

If any step fails, fix the issue and rerun from step 1 — do not hand back partially verified work.
```

A successful edit does not count as completion under this skill. Claude is told to open the page, interact with the change, take before/after screenshots, confirm a console with zero new errors or warnings, and audit Core Web Vitals. Any failure means fixing the issue and starting again at step 1.